Finding out who approved or denied a directory connector for a Claude Enterprise organization takes one field. An owner deciding in claude.ai appears as a `user_actor` with `user_id`, `name` and `email_address`, and an Admin API key appears as an `api_actor` whose `api_key_id` (prefix `apikey_`) survives the key's deletion. No one is shown if the request is `pending`, Anthropic enabled the connector, or the owner left the organization or deleted their account. In the beta Connectors API, this Connector Request field is `resolved_by`.